The `POST /v1/sessions` body for a code review in Claude Managed Agents (beta `managed-agents-2026-04-01`) has five top-level keys. It can be sent only after the agent has been created, since `agent` points at an existing ID.

```json
{
  "agent": { "type": "agent", "id": "agent_abc123", "version": 1 },
  "environment_id": "env_abc123",
  "async_tools": { "type": "enabled" },
  "title": "Code review session",
  "resources": [
    {
      "type": "github_repository",
      "url": "https://github.com/owner/repo",
      "mount_path": "/workspace/repo",
      "authorization_token": "ghp_...",
      "checkout": { "type": "branch", "name": "feature-branch" }
    }
  ]
}
```

The `resources` entry is the part that mounts the repo.